**One class for accounts, tokens and password resets**

Registration, login, token handling and password reset are all covered by a single class in the code that Claude Code returns in the test-driven development example of Anthropic's "Scaling agentic coding across your organization". Failed authentication raises `AuthenticationError`, failed input validation raises `ValidationError`, and a `User` class holds an id, email and password hash. The method signatures are:

```python
def register(self, email: str, password: str, confirm_password: str) -> Dict[str, Any]:
def login(self, email: str, password: str) -> Dict[str, Any]:
def generate_access_token(self, user_id: int) -> str:
def generate_refresh_token(self, user_id: int) -> str:
def verify_token(self, token: str) -> Dict[str, Any]:
def request_password_reset(self, email: str) -> Dict[str, Any]:
def reset_password(self, reset_token: str, new_password: str) -> Dict[str, Any]:
```

That class is `AuthSystem`, and the file is `auth_system.py`.